**Q: To save context we shorten old tool results and recompress earlier images before resending them to the Claude API. The meaning barely changes, so that shouldn't affect thinking blocks, should it?**

It does. On models with preserved thinking, including Claude Fable 5.1 and Claude Haiku 5.5, the API requires the conversation before each replayed thinking block to match, apart from a specific ignore list (for example `cache_control` markers, key order and tool order). Tool-result text, image bytes, `tool_use.input` values and interior whitespace are all compared, as is any other difference outside that list. Trimming an old tool result or re-encoding an image is an edit, so the reasoning after that point is dropped (`drop_block`) or the request fails (`error`).